**How the model sees a `browser_state` block (Claude Messages API)**

`browser_state` is a block in `tool_result` content that describes the caller's browser after a browser toolset member call. The model does not read it directly. Instead, the server takes the block and renders the model-visible text from it, so raw fields such as `tabs` and `state_changes` are never seen by the model.